Every service at a hotel group listens on one agreed port, and the developer of the housekeeping assistant wants the component relaying Claude's traffic to follow suit. That component is the proxy of an MCP tunnel on Claude Platform (research preview), installed with the Anthropic Helm chart and tuned through `gateway.config` in `values.yaml`.

The listening address is one of three fields that cannot be changed this way. The chart always sets `listen_addr`, `tls.cert_file` and `tls.key_file` itself, so values given for them under `gateway.config` have no effect. Other `gateway.config.*` fields pass through to the proxy configuration file. Commonly adjusted ones are `upstream.allowed_ips`, `log_level` and `upstream.tls`. The similar names deserve care: `upstream.tls` is adjustable, whereas `tls.cert_file` and `tls.key_file` are not. Edits take hold through `helm upgrade` with `--version` and `-f values.yaml`.